**Tool removal closes waiting calls in Managed Agents async tools**

Tool removal from the primary thread's agent affects calls already in flight. In a Claude Managed Agents session with async tools, the server closes a waiting call to the removed tool, writes an error result for it (a `user.custom_tool_result` you didn't send, for a custom tool), and ignores any answer that arrives afterward. The script that made the call is not ended and continues. A self-hosted worker can still run a closed call, so the close doesn't prevent the action there.